A developer building a travel briefing app expected to write code that takes Claude's search query, runs it, sends the results back, and repeats until a summary of a destination is ready. With server-executed tools in the Claude API, that code is unnecessary. These are tools that Anthropic runs, such as `web_search` and `code_execution`, and they have their own loop inside Anthropic's infrastructure.

The developer enables `web_search` in the request and sends the traveler's question. Behind that single request, Claude may search, read the results, decide that another search is needed, and keep iterating until it has enough. The application takes no part in those steps. The response contains `server_tool_use` blocks showing what ran and what came back, and in the common case execution is already complete by the time the app reads the answer.